**Plugin connects mid-chat, our `tools` list grows, and we resend the old thinking blocks to Claude Haiku 5.5. Hard error or soft degrade?**

Hard error, unless you asked for something else. Claude Haiku 5.5 has preserved thinking: the `signature` on each `thinking` block records the top-level `system` prompt, the set of `tools` and every message that came before it. Growing the tool set changes that record, so the replayed blocks stop matching what you send. When the Claude API enforces the check, its default response to a mismatch is a 400 error for the request. The softer behavior, where the API drops the mismatched block, happens only if you opt in with `drop_block`, and the reasoning in those blocks is then lost.